When a SOX test shows a reasonable possibility that a material misstatement would not be prevented or detected, the box to tick is Material Weakness. A deficiency that is more than inconsequential is a Significant Deficiency, and a control that did not operate effectively is a Deficiency. A control that operated effectively is marked Effective with exceptions if there were isolated exceptions, or Effective if there were none. These five options make up the conclusion block of the workpaper template in sox-testing, a skill in Anthropic's Finance & Accounting plugin.